**Is there a flag to enable OpenTelemetry on `new Anthropic()`?**

*I've registered a global tracer provider, a context manager and a propagator in my TypeScript app. I expected to also wrap the Anthropic client or pass some "enable tracing" option. What am I missing?*

Nothing is missing. With those three OpenTelemetry pieces registered globally, a client from `@anthropic-ai/sdk` built with no arguments already produces spans for calls like `client.messages.create(...)`:

```typescript
import Anthropic from "@anthropic-ai/sdk";

const client = new Anthropic();
const message = await client.messages.create({
  model: "claude-opus-5-6",
  max_tokens: 1024,
  messages: [{ role: "user", content: "Name three sorting algorithms" }],
});
```

One ordering rule applies: the tracer provider must be registered before the first call that should be traced. The constructor's `openTelemetry` option exists for customizing tracing or switching it off, and this default case doesn't need it.